Access to one Claude model on Amazon Bedrock says nothing about the next, because Bedrock sets the criteria model by model. Any Amazon Bedrock customer can use Claude Haiku 4.5, Claude Sonnet 5, Claude Opus 4.7, Claude Opus 4.8, Claude Fable 5 and Claude Fable 5.1. To learn what a different Claude model requires, open the AWS console and check the page called Amazon Bedrock model access, at https://console.aws.amazon.com/bedrock/home#/modelaccess.